A freelance developer named Tomás is finishing a chat bot for a dental clinic's front-desk staff. He knows incoming requests carry a signature, but he is unsure which string to hash and what the result should look like.

The Zoom plugin for Claude shows the pattern in its Team Chat samples reference. The message to hash is `v0:`, the timestamp header, a colon, and the JSON-stringified body. It is hashed with HMAC-SHA256 keyed by the secret token and written as hex. The request passes only when the `x-zm-signature` header equals that hash prefixed with `v0=`.

```javascript
function verifyWebhook(req) {
  const signature = req.headers['x-zm-signature'];
  const timestamp = req.headers['x-zm-request-timestamp'];
  const message = `v0:${timestamp}:${JSON.stringify(req.body)}`;

  const hash = crypto.createHmac('sha256', SECRET_TOKEN)
    .update(message)
    .digest('hex');

  return signature === `v0=${hash}`;
}
```

Tomás should note the two separators: `v0:` in the message, `v0=` in the comparison.